**Q: I've been writing software for years. I assume the "insights" from Claude Code's Explanatory Output Style plugin are general programming lessons I already know?**

That is not what the plugin asks for. Its README, in Anthropic's `anthropics/claude-plugins-official` repository, states that the insights focus on "Codebase-specific details rather than general programming concepts." An insight here is a short block of 2-3 educational points that Claude is instructed to write before and after writing code.

The README lists three further areas of focus: specific implementation choices for your codebase, patterns and conventions in your code, and trade-offs and design decisions. The subject of the insights is therefore meant to be the project you are working in.